**The `Learning goal` row**

`Learning goal` is the fourth row of the meta block, the six-row description of a math check built with the `k12-check-for-understanding` skill from Anthropic's `k12-teacher-skills` repository. The skill's `references/math.md` file sets its length at two sentences. They cover what a student who has this understanding can do, scoped to the confirmed focus of the check, and how that ability shows up in the check's items.